Your team's responses and the other non-summary Safety Case files last about 7 years, or 2,555 days exactly, in a customer-owned S3 bucket for Enterprise Frontier Safeguards (beta). An earlier version of such a file stays 2,555 days from the moment it is no longer current. Transcripts and Safety Case summaries are much shorter-lived: expiry comes at 28 days, with earlier versions deleted 3 days after that. The bucket's lifecycle rules, created by the setup file, set both schedules.